**I just installed the ai-governance-legal plugin from Anthropic's claude-for-legal repo and I'm not sure how to get going. When is the setup interview supposed to run, and how do I start it myself?**

The setup step is the cold-start-interview skill, which writes your practice profile, the plugin's config file describing how your AI governance team works. It is meant to run when that profile is missing or still contains `[PLACEHOLDER]` markers. It is also meant to run when you say "set up ai governance plugin", "onboard me" or "configure ai governance". To invoke it directly, use this command:

```
/ai-governance-legal:cold-start-interview
```